Estimating monthly spend for a legal glossary builder, a developer sees that retried requests all succeed and assumes that their credits were applied. The retries are Messages API requests sent from a `limited` cloud sandbox on Claude Managed Agents (beta), and they use best-effort mode for the fallback credit.

From such a sandbox, a request that redeems a fallback credit otherwise gets a 400 including `cannot be redeemed from a sandbox with restricted network access; retry without it`. In best-effort mode the API does not return that error. A retry without an appended assistant message runs at the normal price instead.

The absence of a 400 therefore does not show that a credit was redeemed, and the estimate should count those retries at the normal price. The fix for a credit that cannot be redeemed is moving the call out of the sandbox.